Sign-in is wired up for an observatory's stargazing-tips bot on EC2, and its developer wants one line of Claude's text in the terminal as proof. The Anthropic Python client below uses `WorkloadIdentityCredentials`, which performs Workload Identity Federation (WIF): it exchanges a token from AWS Security Token Service (STS) for Claude API access. After that, the request is a `client.messages.create` call to `claude-opus-5-6` with `max_tokens=1024`:

```python
import os

import anthropic
import boto3
from anthropic import WorkloadIdentityCredentials


def get_sts_web_identity_token() -> str:
    sts = boto3.client("sts", region_name="us-east-1")
    resp = sts.get_web_identity_token(
        Audience=["https://api.anthropic.com"],
        SigningAlgorithm="RS256",
        DurationSeconds=300,
    )
    return resp["WebIdentityToken"]


client = anthropic.Anthropic(
    credentials=WorkloadIdentityCredentials(
        identity_token_provider=get_sts_web_identity_token,
        federation_rule_id=os.environ["ANTHROPIC_FEDERATION_RULE_ID"],
        organization_id=os.environ["ANTHROPIC_ORGANIZATION_ID"],
        service_account_id=os.environ["ANTHROPIC_SERVICE_ACCOUNT_ID"],
        workspace_id=os.environ.get("ANTHROPIC_WORKSPACE_ID"),
    ),
)

message = client.messages.create(
    model="claude-opus-5-6",
    max_tokens=1024,
    messages=[{"role": "user", "content": "Hello from AWS"}],
)
print(next(block.text for block in message.content if block.type == "text"))
```

The last line walks through `message.content` and prints the first block whose `type` is `"text"`.